The spelling has been checked three times, character by character. A developer at a pet-sitting marketplace saw Claude Haiku 5.5 listed as available in Microsoft Foundry, put `claude-haiku-5-5` into the code that tidies up sitter profiles, and still receives `Model not found`.

A mistyped or wrong deployment name is only one cause of `Model not found` and `Deployment not found` from Claude in Microsoft Foundry. Two other checks apply:

1. **The model has to be deployed.** The `model` parameter (`Model` in C# and Go) takes the name of a deployment, so the developer confirms that Claude Haiku 5.5 has actually been deployed. Its default deployment name is `claude-haiku-5-5`.
2. **It has to be available in the region.** The developer confirms that the model or deployment is available in the Azure region being used.

In this case nobody had created the deployment yet, so deploying the model is the next step.